**The `/mcp` panel and context use (Claude Code)**

The `/mcp` panel in Claude Code shows MCP servers, the connections to external systems, and is the place to turn off the ones you don't need. Doing so is worthwhile because a connected server takes up room: each one adds its tool names and its instructions to the context that Claude works with.

```text
/mcp
```